**Plan availability of `static_headers`**

Request header authentication, the `static_headers` authentication type for Claude custom connectors, is available on six plans: Free, Pro, Max, Ultra, Team, and Enterprise. It is intended for remote MCP servers that authenticate with a fixed credential, such as an API key or token, rather than OAuth. A custom connector is a remote MCP server that a customer adds to Claude by URL.